A software company already has the pattern `support-*` set for the whole organization so that Claude joins support channels in Slack. Nadia, an Owner, wants only the European workspace's support channels to get an extra bundle of access.

She can do this from that workspace's page in the Claude Tag settings at `claude.ai/admin-settings/claude-tag`. On its **Advanced** tab, the **Auto-join channels** table under **Channels** also lists the organization's patterns, marked **Org-wide**. Nadia selects **Add bundle** on the `support-*` row and picks the bundle. The result is a channel rule, which attaches a bundle by channel name, and it covers only the European workspace's matching channels.

If she later wants to change the text of `support-*`, she edits the pattern itself on the **Slack** page, the level that covers every connected workspace.